**Q: A colleague and I disagree. She says the advisor tool showed up in version 2.23.0 of the Anthropic Java SDK, and I remember 2.24.0. Who has it right?**

You both have grounds. The Anthropic Java SDK published versions 2.23.0 and 2.24.0 on the same day, 2026-04-09, and the release notes of each one list the addition of the beta advisor tool. Version 2.23.0 is the earlier of the two, and the advisor tool was its only listed feature. Version 2.24.0 listed the advisor tool again and also added the Vertex EU region. In both releases the advisor tool was labeled beta.